**What survives from a device's managed settings in Claude for Government**

Signing in to the Claude for Government gateway swaps the policy in a device's managed settings for the organization's own settings, but the swap is not total. The Claude Code command-line tool (early access in Claude for Government) continues to take three kinds of values from the device. One kind is any variable in the `env` block that the organization has not set. Another is the set of keys that Claude Code reads from every admin source. The third is the pair of sign-in keys, `forceLoginMethod` and `forceLoginGatewayUrl`.